**Q: A client's allocation has drifted a little from target. I figure the rebalance skill will always draft trades to bring it back, since that's its whole purpose. True?**

Not true. The portfolio-rebalance-review skill in Anthropic's Claude for Financial Advisors plugin states, "Don't rebalance for rebalancing's sake." It gives two reasons. Drift that stays within bands, the ranges allowed around each target, is fine, and the tax costs of trading can exceed the benefit of getting back to target. When the call is close, the skill tells Claude to show the breakeven so the advisor can see where cost and benefit meet. Any buys or sells it does draft are a plan for the advisor to weigh, not advice.